**Decision guide: `error` or `drop_block` for mismatched thinking**

Models with preserved thinking on the Claude API, such as Claude Fable 5.2 and Claude Haiku 5.5, tie each `thinking` block to the system prompt, tools and messages that preceded it. After an application edits any of these, later blocks stop matching, and an enforced check ends in one of two ways.

| | `error` | `drop_block` |
|---|---|---|
| How you get it | The default | Only by opting in |
| What happens | The request fails with a 400 | The mismatched blocks are discarded |
| What you notice | A visible failure | No failure; the reasoning is lost silently |

**Does your application edit anything already sent?** If earlier turns, the top-level system prompt and the tool list stay as first sent, with no indirect change either, the choice never comes up and no migration is needed.

**Are you hoping `drop_block` solves the mismatch?** It does not. The edit that invalidated the reasoning remains in place, and only the symptom changes. The migration guide for Claude Fable 5.2 calls dropping a stopgap.

**Are you expecting it to be free?** The dropped blocks themselves are not billed. The model, however, re-creates the reasoning it has lost access to, and that can push output tokens up.

**Is the edit one you cannot yet make append-only?** Some recurring causes, such as rolling truncation or tail-kept compaction without the `compact-2026-09-04` beta, have no append-only client-side form. Sending `drop_block` from the swap onward is one option there. Measure the drops before deciding, and treat the lost reasoning as a cost you are accepting.